# How to draft a campaign's content set in Claude Cowork

Claude Academy's "Create on-brand content" is a marketing workflow of about 10 minutes. It uses Claude Cowork to draft a blog post, landing page copy, emails and ad copy in your company's voice.

1. **Add the Marketing plugin, if you can.** It comes with content-production skills, including `/draft-content`, which is already structured to work from a brief and keep to a voice guide. If your admin manages plugins and this one isn't available yet, skip the step. The prompt in step 4 works without the plugin.

2. **Connect your tools.** Claude can do more when it works directly with your systems, so add one connector for each tool you want it to use. Permissions and access stay under your control.

3. **Set the working folder.** Drag the campaign brief, the brand guidelines and two or three of your best-performing past pieces into a single folder on your machine, such as `Content / Spring-Launch`, and point Claude at it. Claude reads its references from this folder and saves its output there too.

4. **Send the prompt.** With the folder selected in Cowork's chat bar, paste:

```
Draft the content set for this campaign: a blog post, landing page copy, a three-email sequence, and ad copy in three lengths. Hold our voice and the approved messaging exactly, and note anywhere the brief was thin so I know what to fill.
```

5. **Collect the drafts.** Each asset lands in the working folder as its own file, next to the brief, guidelines and examples that it was written against.